**I heard someone at Cursor had Claude Opus try to land a rocket on the moon, and it never got there. True?**

True. As a personal test, Cursor engineer Nate Schmidt wired Claude Opus into a programmable space-flight simulator with a one-line prompt: build a rocket and land it on the moon. He let it run on a second monitor for twelve to sixteen hours. The model would launch and run out of fuel in orbit, then add a lot more fuel, and then fail to clear the atmosphere because the rocket had become too heavy. The run ended with no result. Anthropic's July 2026 customer story about Cursor describes the test, which took place a few weeks before Schmidt repeated it with Claude Fable 5.